**Packaging an article so Claude knows its title and address**

Luis builds a help assistant for a gym chain. He has been gluing matching articles into one long string with home-made headers marking titles and web addresses.

The Claude API has a dedicated format for a retrieved document: the search result block. The app sends one block per document, with five fields. `type` is `"search_result"`, `source` says where the document lives (such as its web address), `title` is its title, `content` is a list of text blocks holding its text, and `citations` turns citations on. In Python:

```python
{
    "type": "search_result",
    "source": "help.example.com/freeze",
    "title": "How to freeze a membership",
    "content": [
        {"type": "text", "text": "Freeze a membership from the Account page."}
    ],
    "citations": {"enabled": True},
}
```

With citations enabled, Claude's answer carries the title and source of each article it used.